**Q: Our outbound proxy drops idle HTTP connections after 60 seconds. If Claude waits five minutes for a background export, won't that kill the request?**

**A:** No request is in flight during that time. Async tools on the Claude Messages API let your application answer a slow tool call with `status: "running"` and send the outcome later. When Claude calls the `wait` tool, the call reaches you in a response that has already returned. Your application can then "hold" the call, which only means leaving it unanswered for a while. Nothing stays open, so the proxy has no connection to drop. The API measures no timeout and reads a call's state only from the conversation. Your own code runs the export, does the waiting, and answers the `wait` call in a new request.